An online furniture shop is replacing its old returns assistant with a differently designed one. Several customer conversations with the old assistant are still open. The team wants those to finish normally while nothing new starts on the old assistant, and they were about to add a "disabled" flag to their own database.

Claude Managed Agents has an operation with this effect. An agent is the stored configuration (model, system prompt, tools), and a session is one stateful interaction that references an agent. Archiving the agent is a single request:

```
POST /v1/agents/{id}/archive
```

After the call, the agent is read-only. Sessions that already exist continue to run, so the open returns conversations aren't cut off. New sessions cannot reference the archived agent, so the shop's code has to create its sessions with the replacement agent's ID. The step can't be reversed, since there is no unarchive.